Viktor, a freelance developer, has two questions while building a Claude Code plugin. He needs the type and default of a setting at the top of his command file, and he needs to know how commands work with the other parts of a plugin.

Two reference files in the plugin-dev command-development skill split these topics. frontmatter-reference.md gives the complete YAML frontmatter field specifications: descriptions with types and defaults, when to use each field, examples and best practices, and validation and common errors. That answers his first question.

plugin-features-reference.md answers the second. It covers plugin command discovery and organization, usage of the `${CLAUDE_PLUGIN_ROOT}` environment variable, and plugin command patterns (configuration, template, multi-script). It also covers integration with plugin agents, skills and hooks, plus validation patterns and error handling.